**Q: Is it true I can give Claude a big job, shut my laptop, and it carries on without me?**

Yes. Anthropic's Claude product overview says you can ask something quick or hand off a long, complex task that keeps working after you close your laptop. It lists related abilities as well. With parallel tasks, you run several tasks with Claude at the same time. With scheduled tasks, you set up work that Claude runs again on a schedule you choose. Voice lets you talk to Claude instead of typing. You can also start a task from your phone while Claude works in the cloud; that is automatic on Pro, Max, Ultra and Team plans, and Enterprise plans can opt in.